**Plugins API uploads while content scanning is on**

A Plugins API upload to an organization-owned Claude Enterprise plugin that is unpinned (`served_version_pinned` is `false`) normally becomes the served version immediately, even with content scanning on. The served version is the one members receive. Immediate serving carries a risk: members can be left without the plugin for as long as the new version's content scan runs, and also after that scan fails.